A sales-analytics agent tried to clear out a reports folder, yet the folder is still there and nobody was asked to approve anything. The developer opens the session's events to learn what stopped it.

The agent runs on Claude Managed Agents with the `auto` permission policy, under which the server evaluates each call. The event explains the result:

```json
{
  "type": "agent.tool_use",
  "id": "sevt_01pqr...",
  "name": "bash",
  "input": { "command": "rm -rf /workspace/reports" },
  "evaluated_permission": "deny",
  "evaluation": {
    "type": "auto",
    "evaluated_permission": { "type": "deny", "reason_code": "high_risk" }
  },
  "processed_at": "2026-03-25T14:05:12Z"
}
```

A top-level `"deny"` with the reason code `high_risk` means the server evaluated the call as high-risk and denied it. The `bash` command did not run. The agent receives an error tool result and the session keeps running. The client cannot override the denial: a `user.tool_confirmation` for this event is rejected with a 400.